# Decision guide: when to set `timeout` on a Claude Agent SDK hook

A `HookMatcher` is the entry that registers hook callbacks for an event in the Claude Agent SDK. Its `timeout` field, in seconds, limits how long Claude Code lets each callback run. A callback that goes over is cancelled, and its output is discarded. Two questions decide whether the default is enough.

**How long does the event allow when `timeout` is unset?**

| Event | Default |
|---|---|
| Most events | 600 seconds |
| `UserPromptSubmit`, `Interrupt`, `PreModelSwitch`, `PostModelSwitch` | 30 seconds |
| `MessageDisplay` | 10 seconds |
| `SessionEnd` | 1.5 seconds, from the shorter SessionEnd timeout budget |

`SessionEnd` callbacks are available in the TypeScript SDK and not in the Python SDK.

**What does a timeout cost on that event?**

- A `PreModelSwitch` callback has only 30 seconds by default, and missing the deadline blocks the model switch, because an unanswered hook hasn't approved it. If the callback needs 45 seconds to decide, set a higher `timeout` or the switch won't go through.
- A `WorktreeCreate` callback that overruns makes worktree creation fail with an error, so lengthy work in it needs an adequate limit.
- A `PostToolUse` or `PostToolUseFailure` callback that overruns loses its own output, but Claude Code keeps the tool result and the turn continues.

Set a higher `timeout` whenever a callback's normal running time comes close to its event's default, and start with the events where a timeout blocks the action or makes it fail.